# Code review: a `NO_PROXY` entry for Claude Code artifact reads

**Change under review.** A developer's Claude Code sessions fail with `artifact content fetch failed (proxy refused the connection: HTTP 403)` whenever Claude reads an artifact. The proposed patch to the team's shell setup adds an entry to `NO_PROXY`, the variable that lists hosts to reach without the proxy:

```bash
export NO_PROXY=".claudeusercontent.com"
```

**Diagnosis: agreed.** Artifact content is served from `*.frame.claudeusercontent.com`. Behind a proxy, Claude Code first asks for a tunnel to that host with a `CONNECT` request, and the 403 is the proxy's answer to it. The artifact host was never contacted, so the proxy is the component that refuses.

**Scope: change requested.** The entry is too broad. `.claudeusercontent.com` also takes `bridge.claudeusercontent.com` off the proxy, and organizations that use IP allowlisting need that host to stay on it. Limit the bypass to the artifact host:

```bash
export NO_PROXY=".frame.claudeusercontent.com"
```

**Precondition: please confirm.** A bypass helps only if the network lets Claude Code reach the artifact host directly. If it doesn't, use the fix for a 403 itself: ask the people who run the proxy to allow `*.frame.claudeusercontent.com`.

**Evidence: please attach.** Check the address and credentials in the proxy variable, then run the probe below from the shell that starts Claude Code, substituting our proxy URL. On Windows PowerShell, use `curl.exe`.

```bash
curl -x http://proxy.example.com:8080 -I https://api.anthropic.com
```

Success means that only the artifact host is being refused, which is the case this patch addresses. The same failure here means that the proxy setup needs fixing first.